# Hooks in Claude Code mods

A Claude Code mod reacts to what happens in a session through hooks. A hook is an event handler, meaning a function that Claude Code runs when a named event occurs. Tool calls, submitted prompts and model requests are all events, and so are the start and the end of a session. The mod attaches a function to an event by calling `on(eventName, handler)`.

Each hook stands between the event and whatever Claude Code would otherwise do about it. From that position it has three options: observe the event, rewrite it, or answer it itself.

Claude Code passes three arguments to the handler:

- `$` is the mods API.
- `e` is the event.
- `next` is the next handler.

All the handlers for one event are arranged as a middleware chain. Calling `next(e)` invokes the following link, which is either another mod's hook or, once the chain runs out, Claude Code's own behavior. The call resolves to the result. How a hook treats `next` is what makes it an observer, a rewriter or an answerer.

The simplest case is observation, where the hook does its work and hands the untouched event onward by returning `next(e)`:

```javascript
on('tool.call', async ($, e, next) => {
  $.ui.log('Claude is about to use ' + e.tool)
  return next(e)
})
```

With this hook registered, a dim line appears in the transcript ahead of every tool run. The line starts with the plugin's name, so a plugin called `my-mod` produces `my-mod: Claude is about to use Bash` when Claude reaches for the Bash tool.